**Where cookbooks, vendor plugins and tooling live in claude-for-legal**

Someone looking for a Claude Managed Agents cookbook in `claude-for-legal`, with its `agent.yaml`, its `subagents/` folder and its `steering-examples.json`, will find it under `managed-agent-cookbooks/<name>/`. A plugin that a vendor maintains, such as CoCounsel, is kept apart in `external_plugins/<vendor>/`. The shared company-profile and dashboard templates are stored in `references/`. As for the repository's tooling (`deploy-managed-agent.sh`, `test-cookbooks.sh`, `orchestrate.py`, `validate.py` and `lint-tool-scope.py`), it is all collected in `scripts/`.